Setting up an agent that updates menus in a restaurant's web dashboard, a developer searches for a place to tell Claude how wide and tall the browser is. Meanwhile his code returns page captures at whatever size is convenient, large on one call and small on the next.

There is no such setting. The browser use tool on the Claude API is declared with one `tools` entry, and the toolset declares no display dimensions:

```json
{ "type": "browser_toolset_20260801" }
```

Claude infers the viewport size from the screenshots the application returns. Since the coordinates Claude sends are viewport pixels, measured from the top left of the rendered page, those images establish the frame it works in. The developer should pick one size and return every `screenshot` result at that consistent size throughout the task.